**Q: I assume Claude Tag needs review rules written in some special format before it can check our documents. What template do we convert ours to?**

No conversion is needed. When you ask Claude Tag (`@Claude` in Slack) to review documents, the criteria can be whatever your team already uses. A checklist works, a policy document works, and so does a filing list.

Claude reads the criteria from the channel's connected tool, such as Google Drive, Notion, or Confluence, just as it reads the documents under review. Name the criteria in your message, for example "the review checklist" or "the data-handling policy," along with the document or folder to check. Keep the checklist as a document Claude can read, either in the connected tool or linked in the channel.